Four event planners take turns with a conference agenda that Claude drafted: one edits while the others wait, then announces in team chat that it's free. Any request for Claude gets passed to Lena, who started the agenda.

Neither habit is needed with a shared Claude artifact, which is work that Claude builds and hosts on its own page. In a doc, deck, design, sheet or whiteboard, people with edit access can work at the same time and see each other's changes as they happen. Claude also keeps working on the artifact whenever Lena or a teammate with edit access asks for a change.

Lena clicks Share at the top right and gives the other three edit access. Each needs a Claude account. Claude Sheets and Claude Whiteboards are in beta and on paid plans.